**Q: We're moving our app from Claude Fable 5.2 to Claude Sonnet 5.6. I figured Anthropic's medicine-dose instructions were one universal text, so can we keep ours and trim the wording a little?**

Neither, because the text comes in versions by model. The medication dosing block is the `<medical_guidance>` system prompt text that has the model report a child's over-the-counter dose from the product label. Claude Fable 5.2, Claude Opus 5.6 and Claude Sonnet 5.6 each have a separate one, and they differ in content. The Claude Sonnet 5.6 version, for instance, addresses people who are pregnant or breastfeeding, which the Claude Fable 5.2 version does not. Take the block that matches the model your application calls, here Claude Sonnet 5.6, and copy it exactly as written.